`tres-export-3rd-party-contacts`, a skill in the TRES Finance plugin for Claude Code, labels addresses with a network using a best-effort heuristic based on prefixes. It maps `cosmos1` to Cosmos, `osmo1` to Osmosis, `terra1` to Terra, `addr1` or `stake1` to Cardano, and `bnb1` to BNB Beacon Chain. Addresses of 26–35 characters that start with `D`, `A`, `L`, `M` or `ltc1` are labelled Litecoin/Dogecoin, which the skill itself marks as a best guess.